Different jobs in a Pigment workspace map to different skills. Totals and subtotals go to `aggregating-view-data`, queries on existing data to `analyzing-pigment-data`, and splitting work across applications to `architecting-multi-application-solutions`. Health checks belong to `auditing-a-pigment-application`, a complete build from scratch to `building-a-full-application`, and full-page, custom-coded visualisations to `building-pigment-frames`. All six are included in Pigment, a plugin in the Claude marketplace.